A chess training site slices its 350-line move validator into ten-line chunks and gives each chunk to a separate agent. Thirty-five reports come back, and none of them examines castling as a whole, because that logic crosses several chunks.

Anthropic's orchestration mode example for the Claude API (Python SDK) steers splitting toward concerns. Its `Workflow` tool, which runs subtasks as parallel agents, has this in its description:

```python
"Granularity: scope each subtask to a distinct concern, component, or question rather "
"than per line or per file section. Scale the count to what the user asked for: a "
"focused review of a module of a few hundred lines rarely needs more than about ten "
"subtasks; a broad audit of a large codebase can justify more.\n\n"
```

For the validator, castling, promotion and check detection would each become one subtask. Auditing the site's entire codebase could justify a larger count. Sizing matters for cost too, since fan-out multiplies token usage.